**Remove**, when used on a skill that someone shared directly with you in claude.ai or the Claude desktop app, turns the skill off and doesn't delete it. A skill here is a directory of instructions, scripts, and resources that Claude loads for a particular task. After removal the shared skill remains in your skills list, so you can turn it on again. The outcome differs for a skill you created or uploaded yourself, which removal deletes.